`Anthropic.Core` is where cross-cutting internals belong in the Anthropic C# SDK, according to the CLAUDE.md contributor guide in anthropics/anthropic-sdk-csharp. The name refers both to a namespace and to the directory `src/Anthropic/Core/`. `JsonNodes`, `LazySseBody` and `StreamedToolInput` are the precedents the guide cites. Internals that serve only one feature are handled differently: they go in an internal sub-folder or sub-namespace next to that feature, as `Helpers/Fallbacks/*` does.